Each quarter, an operations director at a nonprofit reports to her board on technology spending. The organization uses Claude for drafting grant applications and for a volunteer-scheduling helper, and a board member has asked how much each one costs. A single total does not answer the question.

Workspaces in the Anthropic API Console, which Anthropic launched on September 10, 2024, provide the breakdown. A Workspace is a separate environment that groups API keys, usage data and settings, and the Console shows API usage and costs broken down by workspace. Anthropic says this makes it easier to track and optimize resource allocation. With grant drafting in one Workspace and the scheduling helper in another, she can read each project's usage and cost separately and bring those figures to the board.